A research nurse helping plan an immunotherapy study wants clear instructions on treating side effects and on when the drug may be given again afterwards. Anthropic's clinical-trial-protocol skill (anthropics/healthcare repository) has Claude organize supportive care in protocol Section 6.2 by toxicity type, for drugs that require dose modifications. Hematologic care covers indications for G-CSF, a growth factor, and transfusion thresholds. Gastrointestinal care covers antiemetics, antidiarrheals and nutritional support. Immune-related care, which applies to immunotherapy such as this study, covers corticosteroid protocols and additional immunosuppression. Organ-specific toxicities get targeted management strategies. Her second question is handled under re-challenge, which means giving the drug again: the skill asks for criteria for re-challenging after a toxicity resolves and for the conditions in which re-challenge is contraindicated. The skill states that professional consultation is required for its drafts.